**We build on Claude Platform. I was told the Compliance API would let us pull every prompt and response our apps send. How do I do that?**

You can't. Conversation content, meaning prompts and model responses, is not available through the Claude Compliance API for Claude Platform. Access to conversation content belongs to the Claude Enterprise side of the API.

What Claude Platform customers get is the activity feed, which holds two kinds of events. Admin and system events record things such as member and workspace changes, API key creation and account settings. Resource events record things such as file creation, downloads and skill changes. So you can see that an API key was created or a file was downloaded, but not what your application asked the model.